A production planner at a food packaging plant wants Claude to see data from the company's ERP system. She has two questions: how to link it, and whether Claude could alter records once it is linked. Her plant runs Infor M3.

The Claude for Manufacturing plugin supports Infor M3 through the company's own M3 MCP server, of which there is one per M3 tenant. The plugin's `known-systems.md` reference says to add that server as a custom connector in Claude's connector settings, using the server address given by the company's Infor administrator. Her first move is therefore to ask that administrator for the address.

On her second question, the plugin only reads from Infor M3, though the server itself exposes writes. If an Infor M3 tool call returns an error, the reference tells Claude to inform the user and fall back to a file export.